An analyst at a shipping firm looks at the usage counts that a modernization tool is about to report for his warehouse system. One count he knows precisely shows up as a rounder figure, and he suspects a bug.

The rounding is intended. In the telemetry of the Code Modernization plugin for Claude Code, any count of 100 or more is rounded to two significant figures before it is sent. The plugin's README gives the example that 17,727 is sent as 18,000. The reason is that a rounded number says roughly how big a system is without saying exactly which system it is. The rule applies to counts from 100 upward, so he should expect larger values to appear approximate and read them as an indication of size.